The live pass is the last step of a Claude Managed Agents reconnect, run after the history from `events.list()` has filled `seenEventIds`. This TypeScript loop handles new events through the application's `handle` function and exits when the session is done:

```ts
for await (const event of stream) {
  if (!('id' in event)) continue
  if (!seenEventIds.has(event.id)) {
    seenEventIds.add(event.id)
    handle(event)
  }
  if (event.type === 'session.status_terminated') break
  if (event.type === 'session.status_idle' && event.stop_reason.type !== 'requires_action') break
}
```

Its first line drops live previews, which have no ID to look up. The two `break` checks sit outside the dedupe block and run for already-seen events too.